**`client.Beta.Bedrock.Agents.New`**

`client.Beta.Bedrock.Agents.New` is the beta method of the Anthropic Go SDK that creates an agent in the Bedrock namespace. It accepts a `context.Context` and an `anthropic.BetaBedrockAgentNewParams` value, with no ID argument, and it sends POST /v1/agents. Two values are returned: a pointer to `anthropic.BetaManagedAgentsBedrockAgent` and an `error`.

```go
client.Beta.Bedrock.Agents.New(ctx context.Context, params anthropic.BetaBedrockAgentNewParams) (*anthropic.BetaManagedAgentsBedrockAgent, error)
```